**Partial results after adding a token allowance**

A team porting a mobile app to a new framework gives its Claude Opus 5.6 agent a 20,000-token allowance for work that takes hours. The agent now converts one screen, lists the rest as out of scope and stops. The team is about to rewrite the prompt.

The allowance is the first suspect. A task budget (`output_config.task_budget`, beta on the Claude Messages API, header `task-budgets-2026-03-13`) tells the model how many tokens the whole agentic loop may use. When the number is clearly insufficient, Claude Opus 5.6 might show refusal-like behavior instead of starting work it cannot complete:

- declining to attempt the task
- scoping it down aggressively
- stopping early with a partial result

If unexpected refusals or premature stops begin after a budget is set, raise `total` before debugging other parameters, and size it from actual task lengths.